**An SSH session that keeps running without a confirmed sandbox**

Shell commands in a Claude Desktop SSH remote session can end up outside the organization's sandbox while the session carries on, because failing to confirm the sandbox doesn't stop a session by itself. An administrator who wants otherwise can require the sandbox in the host's own settings, or refuse sessions on hosts where it can't start. The confirmation comes from the sandbox status check: starting with version 2.26454.0, Claude Desktop asks Claude Code on the host whether the policy's sandbox is both turned on and running.